**Plan mode in Claude Code used to show me a "clear context" choice. It's gone. Removed for good?**

It was hidden rather than removed. Claude Code 2.1.81 (March 20, 2026) changed plan mode so that the "clear context" option was hidden by default, and the same release gave a setting to restore it:

```json
{
  "showClearContextOnPlanAccept": true
}
```

With `showClearContextOnPlanAccept` set to `true`, the "clear context" option came back in plan mode. Without it, version 2.1.81 kept the option out of view.